# Decision Guide: Which PagerDuty Call Changes an Incident?

This guide matches common intentions to write endpoints, as listed in the endpoint reference of the `pagerduty-api` skill in Anthropic's `claude-tag-plugins` repository.

**Is the change to a field of one incident?** Use `PUT /incidents/{id}` with a `From:` header. The `incident` object has type `incident_reference` and can carry `status` (`acknowledged` or `resolved`), `urgency`, `escalation_level`, `assignments`, `priority`, `title` and `resolution`.

**Does it affect many incidents?** `PUT /incidents`, with no ID in the path, is the bulk form. Its body is `{"incidents":[{"id","type":"incident_reference","status",...},...]}`.

**Should several incidents become one?** Call `PUT /incidents/{id}/merge` and list the incidents to absorb under `source_incidents`, each typed `incident_reference`. They merge into `{id}`.

**Is only one alert involved?** An alert is a raw trigger event grouped under an incident. Inspect candidates with `GET /incidents/{id}/alerts`, where `body.details` / `body.cef_details` hold the monitoring system's payload. Then use `PUT /incidents/{id}/alerts/{alert_id}` to resolve the alert or re-associate it with a different incident.

**Does the incident need a snooze?** `POST /incidents/{id}/snooze` takes `{"duration":<seconds>}` and requires `From:`.

**Is more help needed?** `POST /incidents/{id}/responder_requests` adds responders, using `requester_id`, `message` and `responder_request_targets` that point to a user or an escalation policy.

**Is there something to report?** There are two options, and they differ in how they are read later. A note is posted as `{"note":{"content":"..."}}` to `/incidents/{id}/notes`, requires `From:`, and can be fetched with GET. `POST /incidents/{id}/status_updates` reaches subscribers if Status Dashboard is enabled, but it has no GET. Earlier updates show up as `status_update_log_entry` in the incident's log entries, just as earlier responder requests show up as `responder_request_log_entry`.